`Files.Read.All`, `Sites.Read.All`, `Chat.Read` and `OnlineMeetings.Read` are Default read permissions of the Claude Desktop Microsoft 365 connector in Claude for Government. `Files.Read.All` lets Claude read files the member can open in OneDrive and SharePoint, not every file in the tenant. `Sites.Read.All` reads SharePoint site content and files the member can open. `Chat.Read` reads the member's Teams chats, and `OnlineMeetings.Read` reads the member's online meetings.